**Interview questions for an engineer who will maintain federated Claude API access**

Each question concerns Workload Identity Federation on Claude Platform, where the Anthropic SDK swaps an identity provider's JWT for a short-lived token under a federation rule.

**A PHP service fails its exchange. What do you catch, and what is missing?**
`OAuthException`, which gives the HTTP status and the response's error details but no request ID. C# (`WorkloadIdentityException`) also lacks the ID. The SDKs that use `WorkloadIdentityError`, Ruby's `Anthropic::Credentials::WorkloadIdentityError`, Go's `error` and Java's `UnexpectedStatusCodeException` give it on the error, in the exception's response headers, or in the message.

**Can a JWT be verified and still be refused?**
Yes. Claims that miss the rule's `match` block return `401 authentication_error`. A `sub` that fails the case-sensitive `subject_prefix` is recorded as `match_subject_prefix` in the Claude Console's authentication history, and `audience` demands an exact element match. A good candidate decodes the JWT and compares each claim with the rule.

**How does the issuer's key mode change your response to a key-related `401`?**
The cause is a failed fetch of the JSON Web Key Set (JWKS), a stale set, or a signing key absent from it. In `inline` mode the issuer must be updated with the rotated keys. In `discovery` or `explicit_url` mode the JWKS endpoint must be reachable on port 443.

**Why does a bad `ANTHROPIC_IDENTITY_TOKEN_FILE` path appear only at the first request?**
The SDK opens the file lazily, when it exchanges. The file-not-found error calls for checking the projected-token volume mount and the path.

**Is `VAR=""` a safe way to disable a credential variable?**
No. An empty value can win its precedence slot, and authentication then fails with an empty credential. `unset VAR` removes it.